`/runbook` creates or updates an operational runbook, which is a set of step-by-step procedures for recurring tasks. It is a slash command in Anthropic's Operations plugin from anthropics/knowledge-work-plugins. The plugin's README shows this example:

```
/runbook monthly close process
```

The user walks through the process once, and it is documented as a repeatable runbook with checklists, troubleshooting and escalation paths.